A candle maker types "What's selling" between orders and has no time for a full report.

For narrow questions, the growth-pulse skill in Anthropic's Small Business plugin tells Claude to give the slice that was asked for and not force the whole pulse, its five-view growth report, on the owner. The candle maker gets product performance only. The other slices work the same way:

- "How did the campaign do" gets campaign return only, plus the sentiment check.
- "How's the pipeline" gets funnel conversion and stalled deals only.
- "Are we getting reviews" gets sentiment only.
- "Where should I spend next month" gets channel trend and campaign return, with the three closing actions weighted toward budget.

The skill includes these variants because owners often want a slice rather than the whole pulse.